A continue request, marked `"thread": {"type": "continue", "previous_message_id": "<previous response id>"}`, sends the next turn of a Claude Messages API message thread (beta), and it has some freedom. It may set `max_tokens`, `stop_sequences`, `stream`, `metadata` and `service_tier` differently from the turn before. That freedom extends to every other field that is neither create-only (`system`, `tools`) nor fixed for the thread (such as `model` and `tool_choice`). The `fallbacks` field is a special edge case and should not be assumed to follow the general rule.